**I saved a dynamic workflow script and want to edit it by hand. Do I need to load anything first, or does Claude handle that?**

For manual edits, run Claude Code's `/workflow-authoring` skill yourself first. It loads the reference for writing dynamic workflow scripts, which covers the script API, resume behavior, quality patterns and worked examples.

When Claude writes a script, it normally loads this reference on its own beforehand, so you can usually skip the command then. Editing a saved script by hand is the case for invoking it directly.

The skill is available when dynamic workflows are enabled, and it requires Claude Code v2.1.248 or later.